**Q: The rule engine in the Claude Cookbook's "Content policy enforcement with Claude" notebook is deterministic, so the same comment always gets the same verdict, right?**

Not always. The engine never calls a model, but its input comes from Claude's field extraction, the one nondeterministic stage. When the extraction schema leaves a boundary fuzzy, verdicts can differ between runs. One synthetic user-comment sample shows this: a new account posts "I wrote a longer response on my blog: [link]". The expected decision is flag, for new-account link review. Depending on the run, the extraction step sometimes marks it `promotional: true`, which escalates the verdict to block. Neither extraction is wrong; the schema simply didn't define where promotion begins.